The `CLAUDE_AX_SCREEN_READER` environment variable and the `axScreenReader` setting both switch on Claude Code's screen reader mode, which replaces the visual terminal interface with plain, linear text. For anyone using Claude Code over SSH, whichever of the two is chosen has to be set on the remote machine, the one where Claude Code runs.